**Account linking when SCIM is connected**

Account linking is how Claude for Government matches an existing account to an entry pushed from the directory over SCIM. The entry links to the account with the same email address when a provisioning rule (a routing rule that matches synced directory groups) names that person's organization, or at the latest at their next sign-in once they are in an organization. Existing accounts are kept, and none has to be deleted first. A directory deactivation reaches an account only after the link exists.